A person with several Claude tasks running on a schedule, who wants to sign off on every file Claude creates or shares in Drive, has to check those tasks one by one. The approval mode is set per task, so one task's choice does not stand in for another's. The mode to pick for each scheduled task that works through the Google Drive connector is **Manual**.